**Q: My manager wants to see something running on the Claude API soon, and I'd prefer to start from an existing application over an empty folder. Which GitHub repo should I be looking at?**

Look at `anthropics/claude-quickstarts`, whose full address is https://github.com/anthropics/claude-quickstarts. That repository is the home of the Quickstarts, one of the five learning resources in the Claude Platform documentation. Quickstarts are deployable applications built with the Claude API, so what you find there is an already-built app that can be deployed. Note where they live: the Quickstarts are on GitHub under the `anthropics` account, while several other Claude learning resources, such as the Claude Cookbook and the Glossary, have platform.claude.com addresses.